P-384 keys are coming to the TLS certificates of three Claude hosts: `api.anthropic.com`, `platform.claude.com`, and `claude.ai`. Most clients need no changes. Two tasks are still worth doing now for anything that connects to the Claude API: check that your client or proxy supports P-384, and remove any pins on leaf or intermediate certificates.